Thinking that is missing between tool calls in an extended thinking request (type `"enabled"` with `budget_tokens`) can mean that a beta wasn't sent. On Claude Haiku 4.5, Claude Opus 4.5, Claude Sonnet 4.5, Claude Sonnet 4, Claude Opus 4.1, and Claude Opus 4, thinking between tool calls, called interleaving, happens only with it. The Claude Platform beta to send is `interleaved-thinking-2025-05-14`.